Data keys are the keys Anthropic uses to encrypt and decrypt what it stores for you, and under customer-managed encryption keys (CMEK) they are the items that cross between Anthropic and your cloud. They make that trip so that your key management service (KMS) can wrap or unwrap them with your key. Your stored data does not go along. It remains at Anthropic and is never sent to your KMS.